**Q: At some point Claude Code started stopping to ask me things while it was planning a task. Was that a deliberate change, and what else came with it?**

It was deliberate, and it dates to Claude Code 2.0.21. That release added an interactive question tool, and Anthropic's changelog states of the same version: "Claude will now ask you questions more often in plan mode".

For people working with MCP servers, 2.0.21 brought another change: support for the MCP `structuredContent` field in tool responses. The release also added Haiku 4.5 as a model option for Pro users.